**`preferredDisplayMode` needs a side panel that can open**

An MCP server sets `preferredDisplayMode` to `fullscreen` in `_meta.ui` of a view's `ui://` resource so that Claude opens the view in the side panel without a click. A view is one rendered instance of an MCP App's UI on the web or in Claude Desktop. If the side panel can't open, the view stays in the conversation. That happens, for example, when the window is narrow or when the conversation doesn't have the side panel, which isn't available in every organization or conversation.